# Questions about PR Steward's Off option and missing controls

PR Steward is an agent that works on the GitHub pull requests you open. The settings below are under **PR Steward** in **Settings > Code** on claude.ai.

**Does Off mean PR Steward can never run on my pull requests?**
It can still run when you ask. With **Off**, it starts only if you personally comment `@claude steward` or add the `claude-pr-steward-watching` label.

**What would Only when tagged change?**
It widens who can ask. A teammate with write access can then use that label or comment to start PR Steward, as can you.

**Why is there no Edit button next to Instructions for Steward?**
The **Off** option hides it. After you select a different option, click **Edit**, type instructions of up to 1,000 characters, such as "Keep commits small." or "Don't reply to reviewers for me.", and click **Save changes**. PR Steward gets those instructions on every pull request that you open.

**Where is the Mute Steward's progress comments switch?**
It is also hidden while **Off** is selected. Once it's visible and turned on, PR Steward skips most progress-only comments on all your pull requests, beginning the next time it starts on one.

**How is a single pull request muted?**
Post `@claude steward mute` in a top-level comment with no other text. This takes write access to the repository. PR Steward marks the pull request with the `claude-pr-steward-muted` label, which you may also apply yourself. Remove the label or comment `@claude steward unmute` to reverse it.

**I commented `@claude steward unmute` and it's still quiet. Why?**
Check the **Mute Steward's progress comments** switch. A mute that comes from that switch remains in force after the unmute comment.